**Background music from Claude Code**

*Question:* A teammate swears Claude Code has a radio station. Is that a joke? And if it's real, what happens on the box I work on that has no browser at all?

*Answer:* It's real. The `/radio` command opens Claude FM, a lo-fi radio stream, in your browser:

```
/radio
```

A machine with no browser is covered too. When no browser is available, Claude Code prints the stream URL instead of opening it, so you still get the address of Claude FM. As with every Claude Code command, `/radio` is recognized only when it begins your message.